During code review, a tech lead named Henrik asks why the support bot's loading tool bothers to put tags around the instructions it returns. Plain text looks simpler to him.

The bot implements Agent Skills with a dedicated activation tool, and wrapping a skill's `SKILL.md` content in tags such as `<skill_content name="pdf-processing">` has three practical benefits:

- The model can clearly distinguish skill instructions from other conversation content.
- The harness, meaning the agent code around the model, can identify skill content during context compaction, when older messages are truncated or summarized because the context window is filling up.
- Bundled resources are surfaced to the model without being eagerly loaded, through a `<skill_resources>` block with entries like `<file>scripts/merge.py</file>`.

Structured wrapping is a suggestion to consider for dedicated tools. Henrik approves it because his bot compacts long support chats.